**`forward_user_identity` upstreams and 429 responses in the Claude Code gateway**

Upstreams configured with `forward_user_identity` in the gateway changed their handling of HTTP 429 responses in Claude Code 2.1.267 (September 9, 2026). When a developer's email had been forwarded to such an upstream and the upstream answered with a 429, the gateway began passing that 429 back to the developer as-is. It stopped failing over to the next upstream in this case. The reason for the change was to make the proxy's per-user limits hold.